# Decision Guide: Scaling AI Agents Using the 2026 State of AI Agents Report

Anthropic wrote on December 9, 2025 that the question for leaders in 2026 "isn't whether to adopt AI agents but how to scale them strategically." The questions below pair that argument with data from the 2026 State of AI Agents Report, for which Anthropic and the research firm Material surveyed over 500 technical leaders.

**1. Have other organizations seen returns?** Eight in ten did by their own account: 80% said their agent investments were already producing measurable economic returns.

**2. Which obstacle applies to your organization?** The survey identified three primary challenges to check against your own situation:

- Integration with existing systems, at 46%.
- Data access and quality, at 42%.
- Change management needs, at 39%.

**3. How might your team's work change?** Nine in 10 leaders reported that agents were shifting how their teams work. Employees were putting more time into strategic activities, relationship building and skill development rather than routine execution.

**4. What infrastructure is in place?** Anthropic holds that the transition requires purpose-built infrastructure. It lists models optimized for coding and enterprise workflows, frameworks such as the Agent SDK, and tools such as Claude Code, which it says help teams move from prototype to production faster. The first three answers are survey findings, while this fourth is Anthropic's own view.